The lead-triage skill, version 0.1.1, is one of the skills in Anthropic's small-business plugin, kept in the GitHub repository anthropics/knowledge-work-plugins. It scores inbound HubSpot leads by engagement signals, company fit and urgency markers, then ranks the leads worth a call today and attaches talking points. The skill also drafts follow-up emails and proposes calendar times for the business owner to book. Its instructions tell Claude never to send or book anything without the owner's approval.